**What the marketing-claims-review skill does and what it leaves to people**

The marketing-claims-review skill belongs to the product-legal plugin in Anthropic's claude-for-legal GitHub repository. It reviews marketing copy claim by claim, and it states three limits on its own role. A fourth handoff comes at the end of each review.

| Area | The skill's part | Outside the skill |
|---|---|---|
| Copy | Fixes what is wrong and suggests rewrites that keep the energy | Writing the marketing; the marketer owns the voice |
| Evidence | Identifies which claims need substantiation and who has the data | Substantiating the claims |
| Visuals | Flags an image that implies a claim | Reviewing design or imagery, which is a human judgment |
| Next step | Presents a decision tree of options | Choosing a branch, which the lawyer does |

Substantiation here means the evidence behind a claim, such as benchmark data for a speed comparison. The skill points to the gap and to whoever holds the data, but it does not produce the proof.

On visuals, the skill's scope is "words only". Its own example of an image worth flagging is a competitor logo with a red X through it, since that picture implies a claim without any text.

The closing decision tree follows the `## Outputs` section of the plugin's CLAUDE.md configuration file. Five default branches exist: draft the X, escalate, get more facts, watch and wait, and something else. Claude is told to treat them as "a starting point, not a lock-in" and to customize the options to what the review just produced.